**Need Claude to produce Word contracts and Excel price lists from my backend. Must I author and upload something that teaches it those formats?**

No upload is needed. Anthropic provides pre-built Agent Skills, which are packaged instructions and resources for common document tasks, and on the Claude API you reference them by `skill_id`:

- `docx` for Word
- `xlsx` for Excel
- `pptx` for PowerPoint
- `pdf` for PDF

For contracts and price lists, list the `docx` and `xlsx` Skills in `container.skills` on your Messages API request, giving each entry its `type` and `skill_id`. Include the code execution tool in the same request. It is required, because Skills run in that tool's container. Uploading through the `/v1/skills` endpoints is for custom Skills that you create yourself.